# Briefing for a team adopting the Claude Code Base Action

**What it is.** `anthropics/claude-code-base-action`, the Claude Code Base Action, is a GitHub Action for running Claude Code within GitHub Actions workflows and building custom workflows on top of it.

**License.** The project is released under the MIT License, and the details are in the repository's LICENSE file.

**How it reaches Claude.** Three authentication routes exist. Unless a workflow selects something else, the action uses the Anthropic API directly, which needs either an API key or an OAuth token. A team working through Amazon Bedrock or Google Vertex AI has one option on those providers: OIDC (OpenID Connect) authentication, which both use exclusively.

**Setup for the default route with an API key.** Someone has to add the key to the repository as a GitHub Actions secret, a stored value that workflows reference by name. In the repository's Settings, the path is "Secrets and variables" → "Actions", then the "New repository secret" button. The secret is named `ANTHROPIC_API_KEY`, and its value is the pasted key. A step then uses it like this:

```yaml
- name: Run Claude Code with direct prompt
  uses: anthropics/claude-code-base-action@beta
  with:
    prompt: "Your prompt here"
    claude_args: '--allowedTools "Bash(git:*),Read,Glob,Grep"'
    anthropic_api_key: ${{ secrets.ANTHROPIC_API_KEY }}
```

**Credential handling in general.** The action's README extends the use of GitHub secrets to all sensitive values, listing API keys, access tokens and credentials. It also recommends always choosing short-lived tokens when that is possible.